**Settings > Account** on claude.ai contains the section **External apps you signed in to with Claude**, where users unlink an app from their own Claude account. In Sign in with Claude (beta), doing so ends that user's sign-in connection, the lasting link that lets the app get new ID tokens without another sign-in. The refresh token stops working at once, the access token stops within a few minutes, and the ID token stays valid until it expires, 10 minutes after issue. An unlink can't be undone: linking again takes a new sign-in with offline access approved, which makes a new connection.